**`CLAUDE_CODE_DISABLE_CRON`**

`CLAUDE_CODE_DISABLE_CRON` is an environment variable that turns off Claude Code's scheduler for session-scoped tasks entirely.

```text
CLAUDE_CODE_DISABLE_CRON=1
```

With this set, the `CronCreate` tool and `/loop` become unavailable, and tasks that were already scheduled stop firing. One part remains: while the project's `.claude/scheduled_tasks.json` file holds tasks, `CronList` and `CronDelete` stay available, so you can still ask Claude to list or cancel them.